# Worked example: a gut-brain axis reading plan built by Claude

**The request.** In Claude Academy's literature review example, a researcher with PubMed connected to Claude named a topic, the gut-brain axis and its role in depression and anxiety, and listed three sub-questions. These covered microbiome mechanisms in mood regulation, probiotic trial evidence, and the role of inflammation and neurotransmitter production. The prompt asked for the most relevant PubMed papers of the last 5 years, arranged as a structured reading guide in a Word document with clear visual hierarchy, colors keyed to study type, and room for notes.

**The papers.** Claude curated 42 papers:

| Study type | Count |
|---|---|
| Systematic reviews | 12 |
| Randomized controlled trials (RCTs) | 18 |
| Mechanistic studies | 12 |

**The schedule.** Claude arranged them in three phases:

| Phase | Timing | Content |
|---|---|---|
| Foundation Papers | Week 1 | High-impact systematic reviews and meta-analyses |
| Mechanism & Evidence | Weeks 2-3 | Mechanistic studies and the strongest clinical trials |
| Gap Analysis | Week 4 | Emerging research and contradictory findings |

**The document.** The research roadmap contained a visual overview of how the papers were distributed across study types. Each priority paper had a detailed profile with a relevance rating and key findings. Categories were color-coded, and space for notes ran throughout.

**Viewing the result.** The preview that Claude shows in the chat displays only the basic structure of a Word document like this one. The full formatting, color-coding and design elements exist in the file itself, so download and open it to see its true form and to make edits.